**I manage a few Meta accounts and mostly need audits and wasted-spend checks, including on Instagram. Which part of Markifact's Claude plugin handles that?**

That would be the `facebook-ads` component of the Facebook Ads by Markifact plugin. Its marketplace description says it is for working with Facebook Ads through Markifact, and it spells out that this means Meta Ads Manager, "including Instagram ads." The uses it lists match what you need: Facebook Ads reports, account audits, creative fatigue and wasted spend reviews, audiences and lead forms. It is one of two components in the plugin, next to `getting-started`, and ships with the Markifact connector that connects to `api.markifact.com`.